**`id` and `agent` in a List Sessions (Amazon Bedrock) item**

`id` uniquely identifies a session in the response of List Sessions, the beta Claude Managed Agents endpoint on Amazon Bedrock, and it starts with `sesn_`. `agent` records the agent that the session was created from, and it holds just that agent's `id` and `version`:

```json
{
  "id": "sesn_011CZkZAtmR3yMPDzynEDxu7",
  "agent": {
    "id": "agent_011CZkYpogX7uDKUyvBTophP",
    "version": 1
  }
}
```

The session's own copy of the agent is not in the list; retrieve the session to read it.